Grain's set of tools for Claude goes beyond searching and fetching meetings. The Claude marketplace listing for this meeting capture and transcription product also names these four:

```
suggest_calendar_event
suggest_email_draft
myself
list_workspace_users
```

Two of them begin with `suggest` and concern a calendar event and an email draft. The remaining two are `myself` and a tool for listing workspace users.